# Questions and answers: who and what the MCP AI Contribution Policy covers

**Which repositories follow the policy?**
All repositories in the `modelcontextprotocol` organization on GitHub, found at github.com/modelcontextprotocol. The Model Context Protocol (MCP) specification, SDKs, reference servers and tooling are all included.

**Can maintainers use AI?**
Yes. Maintainers and trusted collaborators may make use of AI when contributing to MCP projects. They have been vetted on two counts: they deeply understand the project, and they have the domain expertise to steer AI agents in the right direction.

**Does that vetting excuse them from disclosing?**
No. The same disclosure policy applies to maintainers and trusted collaborators as to other contributors.

**What does a disclosure look like?**
It can be a single sentence. One example for a pull request (PR) that an agent mostly wrote is:

> This PR was written primarily by Claude Code.

A more detailed example describes lighter use, where AI helped with comprehension and a person wrote the solution:

> I consulted ChatGPT to understand the codebase but the solution was fully authored manually by myself.

**Does the policy say anything about spaces outside GitHub?**
It addresses the project's contributor Discord server directly. AI-generated messages are met with zero tolerance there, since the server is a place for productive human-to-human discussion.

**Would a disclosure sentence make an AI-generated Discord message acceptable?**
It would not. Posting AI-generated messages in the contributor Discord server is prohibited whether or not the AI use is disclosed.